Jonas works on an open-source mapping library and sets up a repeating check on a slow test run in a Claude Code cloud session, using `/loop`. He plans to walk away and wonders whether the repetition will keep going however long he is gone.

In a cloud session, a timer stops with its container, the environment the session runs in. Claude Code 2.1.319 made this visible by adding a note to `/loop` confirmations in cloud sessions saying that a timer stops with its container. The confirmation also offers a loop that survives.

So when Jonas starts his loop, the confirmation tells him about the limit up front. If he needs the check to outlast the container, he accepts the offer of the surviving loop.